**The behavior exists, but text search can't find it**

Rafael volunteers on the membership site of an amateur football league. The signup form clearly rejects malformed addresses, and he wants to add another rule, yet no filename hints at the check. Searching for "email" returns hundreds of matches in templates and fixtures.

Claude Code, a coding agent that reads the repository, can locate a behavior from a description when filenames and simple text search fail. Rafael types:

```
> where do we validate email addresses in this codebase? I want to add a new rule
```

Claude Code searches the repository, opens candidate files, and returns file paths and line numbers with enough surrounding context for him to identify the correct match. If the check appears in multiple locations, Claude Code indicates which one is the source of truth, so Rafael knows where the new rule belongs.